**Q: A colleague told me BigQuery doesn't have `ILIKE`. Is that true? And while I'm here, what do I use for regex in each warehouse?**

Your colleague is right. The sql-queries skill in Anthropic's knowledge-work-plugins Data Analyst plugin shows `ILIKE`, the case-insensitive pattern match, for PostgreSQL, Snowflake and Redshift, and notes that BigQuery has no `ILIKE`, so it lowercases the column instead:

```sql
-- PostgreSQL, Snowflake, Redshift
column ILIKE '%pattern%'

-- BigQuery
LOWER(column) LIKE '%pattern%'
```

Regular expression matching looks different in all four dialects, and BigQuery writes its patterns as raw strings with an `r` prefix:

```sql
-- PostgreSQL
column ~ '^regex_pattern$'

-- Snowflake
REGEXP_LIKE(column, 'pattern')

-- BigQuery
REGEXP_CONTAINS(column, r'pattern')
REGEXP_EXTRACT(column, r'pattern')

-- Redshift
REGEXP_INSTR(column, 'pattern') > 0
```